Before Anthropic can run a hosted agent, it needs answers to two questions: what the agent is, and where its tools execute. Claude Managed Agents takes each answer as a separate configuration from the developer. What the agent is, meaning its model, system prompt, skills and tools, goes into an agent config. Where it works, meaning the sandbox, goes into an environment config.